**Q: I photocopy everything for my math classes. Am I right that `k12-lesson-differentiation` keeps its graphs black and white and leaves the ones students plot on empty?**

Yes on both counts. Anthropic's skill has its Python-drawn figures done in black on white so they photocopy, and a figure students plot or mark on is drawn blank. Grid cells are square and at least a quarter inch, so −8 to 8 needs about 4 inches, and a number line students mark runs most of the page's width. The figures it lists as worth drawing with Python are coordinate planes, number lines, grid or dot paper, bar and line charts, fraction bars, clock faces, labelled shapes, circles and angles.